`stop_reason: "pause_turn"` can end a Messages API response while a call to the Claude API's advisor tool (beta) is still pending. A completed advisor call normally adds two blocks to the assistant content: `server_tool_use`, followed by `advisor_tool_result`. In the paused case, the response holds the advisor's `server_tool_use` block, but the matching `advisor_tool_result` is absent because the advisor call hasn't been run to completion yet.